Model-specific prompt gains are eval improvements from prompt edits that hold only for the model they were tuned on. Measurements made during cost-reduction work on Claude-powered apps showed this pattern twice: one model family gained +30 points and another gained +15 points, and each gain belonged to its own model. A further limit showed up on one newer model, whose failure mode could not be addressed through the prompt at all. These numbers indicate the shape of results, so re-measure on your own eval.